# Postmortem: per-session sandboxes kept closing after one minute

**System.** We serve a `self_hosted` environment in Claude Managed Agents (beta) with the `ant` CLI and give every session its own sandbox. The host runs `ant beta:worker poll` with an `--on-work` script, and that script starts a sandbox whose entrypoint is `ant beta:worker run`. Without `--on-work`, the poller would run sessions and their tools in its own process.

**Symptom.** Our users often pause for several minutes between messages, so we wanted sandboxes to wait five minutes. They exited after about one.

**The command we deployed.**

```bash
ant beta:worker poll --on-work ./start-sandbox.sh --max-idle 300s
```

**Cause.** A poller that has an `--on-work` script ignores `--max-idle`. The process that counts idle time was `ant beta:worker run` inside the sandbox, which received no flag and used the default of `60s`. `--max-concurrent-calls` follows the same rule and would also have been ignored in that position.

**Why some sandboxes lived longer.** Time that a session spends idle with a `requires_action` stop reason is not counted toward the limit, so those sessions did not trigger an exit, and the problem looked intermittent at first.

**Fix.** We removed the flag from the poller and added it to the sandbox entrypoint:

```bash
ant beta:worker run --max-idle 300s
```

**Alternative considered.** `--max-idle 0` turns off the timeout. We kept a finite value because we want `ant beta:worker run` to exit once a session goes quiet. One reviewer proposed `-1`, which is the value that removes the limit for `--max-concurrent-calls`; the idle timeout is disabled with `0`.

**Note for our in-process test host.** There the poller has no script, so it honors `--max-idle` itself, and when the time runs out it moves on to the next work item instead of exiting.